# How Claude for Outlook differs in a third-party platform deployment

Organizations can deploy Claude for Microsoft 365 through Amazon Bedrock, Google Cloud Vertex AI, Microsoft Foundry, or an LLM gateway. Outlook has requirements that Excel, PowerPoint, and Word don't share.

The first concerns the manifest, the file that an admin uploads to Microsoft 365 to deploy the add-in. Microsoft gives mail applications a different add-in schema, so one file cannot cover Outlook together with the other three apps. If you tell the setup wizard that Outlook is in scope, it writes `manifest-outlook.xml` next to `manifest.xml`, and you upload each one as a separate custom app.

The second concerns data access. Claude for Outlook reaches mail and calendar data through Microsoft Graph. Whichever platform serves the model, a Global Administrator or a Cloud Application Administrator has to grant consent once for the whole tenant. Granting it ahead of deployment spares users individual prompts. The Graph token remains inside each user's Outlook client, and neither your gateway nor Anthropic receives it.

Consent can go to Anthropic's app or to one of your own. Where policy forbids consenting to a third-party multi-tenant application, register a single-tenant Entra application with the same delegated Graph permissions (`Mail.ReadWrite`, `Calendars.Read`, `User.Read`, and `offline_access`). Pass its client ID to the setup wizard as `graph_client_id`.

The third concerns models. On third-party platforms, Claude for Outlook supports Claude Opus 4.7 and later and Claude Sonnet 5 and later, and older generations are unavailable there. Messages in Outlook can fail when the connection offers none of these models under an ID that Outlook accepts.